Ranked from highest base price to lowest, in dollars per million input and output tokens, Claude Fable 5.2 comes first at $8 / $40, followed by Claude Opus 5.6 at $4 / $20. At the bottom is the starting price of Claude Haiku 5.5, from $0.10 / $0.50. The $2 / $10 tier in between holds two models: the current Claude Sonnet 5.6 and the legacy Claude Sonnet 5.5.